Claude in Excel can explain a workbook that somebody else built. Asked how the tabs connect, it maps the structure: how the schedules tie together, where the data flows and what feeds into what. A typical case is a multi-tab ASC 606 revenue recognition model that an accountant inherits during an audit or acquires in a transaction.